How much cached work an edit throws away depends on how early in the prompt the edit lands. In the Claude Messages API, two request fields sit before any conversation turn. Rewording the instructions in the top-level `system` field discards the prompt cache for all content that follows, because `system` precedes every message. Adding, removing or altering a tool definition reaches even further: the whole conversation loses its cache, because `tools` is the first element of the cached prefix.